**`status`, `archived_at` and `paused_reason` on a listed deployment**

`status` on an entry returned by `anthropic_beta_deployments`, the Anthropic Terraform provider's data source for Claude Managed Agents deployments, is a computed value: `active` or `paused`. An archived deployment reports `active` and has `archived_at` set, while `archived_at` is null for a deployment that is not archived. `paused_reason` explains why a deployment is paused; it is non-null exactly when `status` is `paused` and null otherwise.

```hcl
data "anthropic_beta_deployments" "paused" {
  status = "paused"
}

output "reasons" {
  value = data.anthropic_beta_deployments.paused.items[*].paused_reason
}
```